`ANTHROPIC_AUTH_TOKEN` and `ANTHROPIC_API_KEY` share second place in the Anthropic SDK's credential precedence chain, and either one overrides Workload Identity Federation (WIF) entirely. A migration from API keys to WIF therefore includes unsetting them. Blanking is not a safe substitute, because a variable set to an empty string can still occupy its slot in the chain. The same advice covers any unused credential variable.

```bash
unset ANTHROPIC_API_KEY
unset ANTHROPIC_AUTH_TOKEN
```